It is month end, and a part-time bookkeeper for a coffee importer dreads scrolling through dozens of possible invoices for each incoming crypto payment. He wants a short list that he can judge at a glance.

When suggesting invoices or bills for a transaction, the `tres-invoice-bill-matching` skill in the TRES Finance plugin for Claude Code tells Claude to present at most 5, as a numbered list with the best fit first. It never allows more, on the reasoning that "too many choices is worse than too few."

Every row shows the confidence tier, the dollar amount, the customer or vendor name, the `invoiceNumber` or `billNumber`, the due date, and the `primaryMatchFactors`, with values such as `amount_exact` or `contact_match`. The bookkeeper then picks a number, or types `more` to widen the search.